Converting fractions to whole numbers for below-level students would eliminate the key challenge of a problem, so Claude is told not to do it. Numbers normally stay identical across tiers, and a change for Below is allowed only when the mathematical structure survives in full. The story, context, core question and the structural challenge targeted by the standard are likewise shared by all levels, while worksheet scaffolds, conferring supports and the depth of extension prompts can differ. Anthropic's `k12-lesson-differentiation` skill calls this invisible modifications, rule R6 of its math reference.